**How to Find a Policy, Evidence or Audit Tool in the Sprinto Plugin's Tool List**

The Sprinto plugin's listing in the Claude marketplace gives its tools as a list of names. These steps help in locating the one that matches a piece of policy, evidence or audit work.

1. Read past the prefix. Each listed Sprinto tool starts with `action__`, followed by an uppercase action name, as in `action__ADD_VENDORS`. Because the prefix is the same everywhere, the uppercase part is what tells the tools apart.

2. For policy work, look for the word POLICY. It appears in `action__ADD_POLICY`, `action__ADD_POLICY_EXCEPTION`, `action__APPROVE_POLICY_V2` and `action__ASSIGN_POLICY_ACK_TO_EMPLOYEES`. These four use three different verbs: ADD, APPROVE and ASSIGN.

3. For evidence work, look for EVIDENCE. The matches are `action__ADD_MANUAL_EVIDENCE`, `action__ADD_MONITOR_CUSTOM_EVIDENCE` and `action__ARCHIVE_ORG_EVIDENCE_REQUEST`. The last of these is the one whose name refers to an evidence request and whose verb is ARCHIVE.

4. For controls, frameworks and audits, look for CONTROL or FRAMEWORK. This turns up `action__ADD_CONTROL_FRAMEWORK_MAP`, which contains both words, along with `action__ADD_CONTROL_TO_AUDIT` and `action__ADD_FRAMEWORK_PRINCIPLE`.

5. Copy the name exactly. Similar names are easy to confuse: `action__ADD_POLICY` and `action__ADD_POLICY_EXCEPTION` are separate entries, and the policy approval tool carries a `_V2` ending that the other policy tools lack.